**Confidence filtering and where it belongs in a review harness**

Confidence filtering is the act of discarding findings that the model is unsure about. For code review with Claude Sonnet 5, moving it out of the finding step often helps. A harness that already has a verification, deduplication or ranking stage should state explicitly to the model that its job while finding issues is coverage rather than filtering. The recommended prompt that opens with "Report every issue you find" remains usable even in a harness where no second step exists.